A few words are enough to prompt Claude for many business tasks when the steps have been supplied in advance. Those steps come from skills, meaning task-specific instruction sets, and the data comes through connectors that the skills read from. Skills packaged together with their connectors make up what Claude calls a plugin. Installing the Small Business plugin gives Claude the steps for its range of tasks ahead of any request.